A freelance developer has agreed to connect a small clinic-scheduling tool to Zoom and has stalled at the login step. She has app credentials to set up and no clear idea of which kind of authorization to use. The partner-built Zoom plugin in Anthropic's knowledge-work-plugins GitHub repository has a slash workflow for this, `/setup-zoom-oauth`. It is implemented as a skill at `skills/setup-zoom-oauth/SKILL.md`, and its purpose is implementing Zoom authentication correctly.

The skill's description names five occasions for using it: setting up app credentials, choosing an OAuth grant (the flow by which the app gets authorized), requesting scopes (the permissions it asks for), handling token refresh, and debugging auth failures. Her problem falls under the first two. Once the directory is installed as a local Claude plugin, the workflow she wants is:

```
/setup-zoom-oauth
```